**Do all Claude plans get the same amount of usage?**

No. Each Claude subscription plan, such as Pro, Max, Ultra or Team, comes with its own usage allowance, meaning how much you can interact with Claude over a period of time before waiting for a reset. Paid plans offer higher limits. A friend on a different plan may therefore be able to send more or fewer messages than you before reaching a limit. The plan isn't the only influence, since conversation length and complexity, the features used, the model and the effort level also affect how quickly an allowance is consumed.